**`requires_action` with async tools**

`requires_action` accompanies an idle event when a Claude Managed Agents (beta) session has tool calls waiting on the client. Under async tools, which let the agent proceed while calls are open, it isn't a promise that everything stays stopped until all calls are answered. The thread can return to `running` after a subset of your answers, or with no input from you. Messages needn't be held back either, so a client can send a `user.message` while calls remain open.